**Q: Does the order of `events.send()` and `events.stream()` matter at the start of a Claude Managed Agents session? I figured the stream would simply hand me everything from the beginning.**

The order matters: open the event stream first, and send the kickoff event (the first message that sets the agent working) only after that. The stream is delivered over SSE, which has no replay. If the kickoff goes out first, the agent may process it and emit its first events before your consumer is attached, and you miss them.

In the TypeScript SDK, that means awaiting `client.beta.sessions.events.stream(session.id)` before calling `client.beta.sessions.events.send()`. Clients in other languages follow the same shape: stream, then send, then read.